# Decision guide: how high should the accuracy floor be for a Claude model?

Before comparing Claude models on a task, you need an accuracy floor, meaning the share of test cases a model must answer correctly before you would ship it. Settle this number without looking at model prices, because a model that falls short of it is of no use however cheap it is.

**The question to ask:** what does one wrong answer cost? The floor rises with that cost.

| Cost of one wrong answer | Floor |
|---|---|
| About 5 minutes of manual checking, with room for 5 checks in 50 reports | 90% |
| $1,000, for example because the error reached a client | 100% |

**When errors are cheap to fix.** The first row comes from Meridian, a fictional engineering consultancy in Claude Academy's evals course. One prompt pulls the project ID, the schedule status, and the top risk out of 50 Markdown project reports each month. A wrong answer sends someone to check that report by hand for about 5 minutes, and the engineers can absorb 5 such checks a month. Five of 50 is 10%, which leaves a floor of 90%.

**When errors are expensive.** At $1,000 per mistake the floor goes to 100%, and what the model costs hardly matters.

**What the floor does afterwards.** It removes candidates. In Meridian's demo, recorded in August 2026, Claude Haiku 4.5 got 42 of 50 cases right, or 84%, and did not clear the 90% floor. Claude Sonnet 5 and Claude Opus 5 each got all 50 right. Those scores describe that task with that prompt, and results will differ on newer models.